A customer may want a ceiling on how much a vendor's app can charge to its Claude organization each month. Reaching that ceiling makes the Claude API refuse further requests that the app bills to the customer, and so does reaching the monthly spend limit of the customer's whole organization. In Linked billing, the beta feature that lets customers pay for Claude usage in another company's product, the per-app ceiling is the spend cap, which the customer can set while approving the app.